**Fine-tuning**

Fine-tuning is the training stage that layers assistant behavior onto a pretrained AI model, meaning one that so far only completes documents by predicting what comes next. Claude Academy's course on AI capabilities and limitations names three behaviors that it adds. The model treats the user's input as a request, it answers rather than rambles, and it declines harmful asks.